A short, improvised request such as "convert report.pdf to markdown" is enough for decent results, so users are able to handle document formatting on their own. The output is likely to be much better, though, when the instructions were designed specifically for that job and thoroughly tested. Closing this quality gap is the reason a Model Context Protocol (MCP) server offers prompts, which are specialized instructions that the server's authors engineer and test for clients to use with Claude.